# Questions and answers: retiring long-term tokens for Claude in Amazon Bedrock

**What is being retired?** A bearer token, called an Amazon Bedrock API key by AWS, authenticates a call without request signing. AWS recommends the long-term type only for exploration, and an administrator can deny IAM users its use.

**Our code calls only `bedrock-mantle`. Is one Deny statement enough?** No. The same token also works on `bedrock-runtime`, so write a statement for each endpoint. The first denies `bedrock-mantle:CallWithBearerToken` and tests `bedrock-mantle:bearerTokenType`. The second denies `bedrock:CallWithBearerToken` and tests `bedrock:bearerTokenType`. The prefix for the `bedrock-runtime` endpoint is plain `bedrock`.

**How does each statement single out long-term tokens?** It uses the `StringEquals` operator to require that its condition key equals `LONG_TERM`. `Resource` is set to `*` in both statements.

**How do we cover IAM users who do not exist yet?** Attach the policy as a service control policy (SCP) to the member account in AWS Organizations. Every IAM user in that account then has long-term tokens blocked, including those added later.

**Which credentials will our SDK clients use afterward?** A `bedrock-mantle` client chooses in this order:

1. Credentials passed when the client is created come first.
2. The `AWS_BEARER_TOKEN_BEDROCK` environment variable comes next.
3. The AWS credential chain follows, and it includes `AWS_ACCESS_KEY_ID`, `AWS_SECRET_ACCESS_KEY`, and `AWS_SESSION_TOKEN`.

A long-term token left in `AWS_BEARER_TOKEN_BEDROCK` still wins over the chain, so clear it from any environment that should fall through to step 3.